Every Monday, Samuel, who runs release operations at a game studio, opens the team's task board and copies finished work and coming deadlines into an update by hand. He would like that gathering step done for him.

The status-report skill in the Operations plugin, from Anthropic's anthropics/knowledge-work-plugins repository, covers this on one condition: a project tracker must be connected. The skill refers to that connector with the placeholder `~~project tracker`. When it is connected, the skill tells Claude to pull project status, completed items and upcoming milestones automatically. It also tells Claude to identify at-risk items and overdue tasks. Without a connected tracker, `/status-report` still works standalone, with Samuel providing the context and details himself.